The Workable MCP server, which connects an AI assistant to Workable for hiring and HR work, includes tools for retrieving candidate information. Its Claude marketplace listing shows these six:

```
get_candidates
get_candidate
get_candidate_activities
get_candidate_activity
get_candidate_offer
get_disqualification_reasons
```

All six names begin with `get_`. Two of them come in plural and singular pairs, one pair for candidates and one for candidate activities, while the remaining two concern a candidate's offer and the reasons for disqualification.